Unsure whether an unusual MCP connector server name will survive the move to Claude Sonnet 5.6? Test it directly by sending the model a request that includes the server. A name that is empty, too long or has an unsupported character produces a 400 error. The repair is to pick a new name and apply it twice: under `tools` (`Tools` in C# and Go) and under `mcp_servers` (`mcpServers` in Java and PHP, `McpServers` in C#, `MCPServers` in Go).